Project tagging through the Admin API is a beta capability for Claude Enterprise organizations that are eligible for it. It lets an organization's own software put labels called project tags, such as `team` set to `legal`, on claude.ai projects so that reports can group usage and cost by those labels. An eligible organization already has access and has nothing to turn on. An organization that uses the Claude Console rather than Claude Enterprise breaks down cost by workspace with the Usage and Cost Analytics API instead.